A cleared `mcp_servers` field in `agent_with_overrides` fails with a 400 error in Claude Managed Agents (beta) when the session's tools still include an `mcp_toolset` referencing one of the agent's servers. The fix is a `tools` override in the same request that leaves those entries out. This Python example removes every tool, which is accepted only when the session's effective `skills` is empty; otherwise, list the tools to keep.

```python
session = client.beta.sessions.create(
    agent={
        "type": "agent_with_overrides",
        "id": agent.id,
        "tools": [],
        "mcp_servers": [],
    },
    environment_id=environment.id,
)
```